# Decision Guide: How Should You Evaluate Summaries Written by Claude?

The advice here follows "Summarization with Claude", the Claude Cookbook guide dated August 7, 2024, whose topics include summarization prompts, metadata extraction, documents beyond typical token limits, automated evaluation and iterative improvement.

**Are you looking for one objective score?** Expect not to find it. Summary quality is notoriously hard to assess: clear-cut, objective metrics are often missing, in contrast to many other natural language processing tasks, and different readers value different aspects of a summary.

**Is ROUGE enough by itself?** ROUGE scores are a traditional empirical method of automated evaluation, and they are useful. They are limited, though, in capturing nuanced qualities such as coherence, factual accuracy and relevance. If those qualities matter for your summaries, add other checks beside ROUGE. Promptfoo custom methods are the guide's other named example of automated evaluation.

**Have you settled who the summary is for?** Decide this before picking checks. The "best" summary depends on three things: the use case, the target audience and the desired level of detail. A brief overview of a lease and a detailed account of its clauses call for different standards.

**What should the final evaluation contain?** The guide draws on three kinds of check together:

- automated metrics, ROUGE scores among them
- regular expressions, which match patterns in the text
- task-specific criteria, written for the job at hand

No fixed recipe is prescribed. The most effective approach is often a tailored combination of techniques chosen to suit the particular summarization task.